**Decision guide: messages, logs and notes in the Zoom Contact Center API**

Several Zoom Contact Center API paths end in `messages`, and they belong to different tags. This guide follows the inventory in the Zoom plugin for Claude, kept in Anthropic's knowledge-work-plugins repository.

**To send a message,** use the Messaging tag's only operation, `POST /contact_center/messages` (`SendaMessage`).

**To read history or logs,** use the Logs tag, whose five operations are all GET:

- Email message history: `/contact_center/email/messages` (`getEmailMessageHistory`)
- Message history: `/contact_center/messaging/messages` (`getMessageHistory`)
- SMS logs: `/contact_center/sms` (`listSMS`)
- Voice call logs: `/contact_center/voice_calls` (`listVoiceCall`)
- Work item message history: `/contact_center/work_item/messages` (`getWorkItemMessageHistory`)

**To work with inbox messages,** pick the scope first. If the target is the whole account, `/contact_center/inboxes/messages` lists with GET (`listInboxesMessages`) and deletes with DELETE (`inboxesMessagesDelete`). If it is one inbox, `/contact_center/inboxes/{inboxId}/messages` offers GET (`listInboxMessages`) and DELETE (`inboxMessagesDelete`). If it is a single message to remove, call `DELETE /contact_center/inboxes/{inboxId}/messages/{messageId}` (`inboxMessageDelete`).

**To read or change notes,** turn to the Notes tag, whose four operations sit under engagements. Without an engagement ID, `GET /contact_center/engagements/notes` lists notes (`notes`). With one, `GET /contact_center/engagements/{engagementId}/notes` lists that engagement's notes (`engagementNotes`). A specific note at `/contact_center/engagements/{engagementId}/notes/{noteId}` is fetched with GET (`getNote`) and updated with PATCH (`noteUpdate`). The plugin's inventory lists neither a create nor a delete operation under Notes.